To keep a long translation run moving, a game localization shop wrote a loop: whenever a turn stops with `tool_use_limit_reached_error`, the client nudges the agent to carry on. It works, and nobody watches it over the weekend.

The nudge is the right move. In self-hosted Claude Managed Agents, a turn that ends with `tool_use_limit_reached_error` continues when you send the session a `user.message`. The risk lies in automating it. A client that always sends that message lets the session spend an unlimited amount.

Pair the loop with a session budget, which limits what the session can spend. A Managed Agents budget's amount is given in cents, so "500" means $5. Set the budget on every session that the client continues automatically.